**Q: My task is in Skip all approvals, but Claude in Chrome keeps asking about sites. I'm on Claude Desktop 20.12914.0, third-party (3P). Why?**

A: In Claude Desktop 20.10192.0 to 20.12914.0 on 3P, a **Skip all approvals** task uses most sites through the Claude in Chrome extension without asking only if both of these are true:

- `autoModeEnabled` is `true`.
- The task's model supports Auto mode.

If either condition fails, Claude asks in such a task until February 16, 2027, when Claude Code's built-in safety check ends for all organizations. After that date, Claude uses most sites without asking. In every mode, Claude also asks before each action on a site that Anthropic rates as high-risk, and it can't use sites your admin blocks.